**Questions and answers: one Claude model or two?**

*What should be tried before adding a second model?* An effort sweep on a single model, plus a price for the stronger model working alone. Single-model baselines have repeatedly been competitive in Anthropic's runs.

*Does an advisor beat raising effort?* In the advisor design, a cheaper executor drives the loop and asks a frontier model about hard decisions. On Anthropic's coding benchmark, the flagship pairing gained approximately what more effort on the executor model gained.

*Can I add an advisor and lower effort at once?* That combination is risky. With less effort, consultation can collapse from most tasks to nearly none, leaving the pair scoring under the executor alone. A cheap signal should decide when to consult, because the executor lacks the judgment needed to identify hard cases.

*When does an orchestrator help?* An orchestrator is a frontier model that plans and hands bulk work to cheaper workers. It needs many independent pieces, ideally more than one context window holds. On work bigger than any context window it halved the solo frontier model's cost, roughly, and scored lower. On routine search it also cost about half on average and less at the expensive tail, but the harder full set reversed that outcome.

*When does it lose?* Whenever the work is a single dependent chain or fits in one context. Planning, handoff and merging become overhead, and the coordinator's model alone at lower effort won each measured case.

*Might a cheaper single model be enough?* Yes, if it nearly saturates the workload. On one coding subset, the model a tier below Claude Fable 5.1 matched Claude Fable 5.1 at default effort for a fraction of the cost.